Noor, a neuroscientist, knows exactly which question about synaptic pruning she wants answered and which outcomes would be meaningful. What slows her down is everything after that: reading papers, setting up the analysis and writing it all up.

Claude Academy's AI Fluency for Scientists (beta) course calls the arrangement that fits her "You at the front", one of five roles for dividing a research workflow with an AI. Noor frames the question and decides what matters. The AI helps carry out what follows: it searches the literature, plans the analysis, runs the analysis, interprets the results and drafts the write-up. She starts by stating her question to Claude in her own terms, and she remains accountable for the finished work.